**Q: Which pattern checks does root-cause-capa run?**

The root-cause-capa skill in Claude for Manufacturing runs four kinds of check, all computed in code:

- **SPC drift.** SPC is statistical process control, and drift is tested against computed control limits and run rules.
- **Clustering.** Results are grouped by lot, shift, operator, machine and tool change, and each grouping is reported against its base rate.
- **Correlation with a maintenance event.** This check depends on the time alignment between systems having been verified first.
- **Recurrence.** This is carried forward from the search made when the nonconformance report was created.

The skill also tells Claude to report checks that came back clean separately from checks that could not run, because those are different states.